# A conversation before install day: MCP tunnels on Claude Platform

*A new engineer and a colleague go over a planned deployment of the research-preview MCP tunnels feature.*

**Priya:** Do we need Kubernetes for this?

**Tomás:** A Kubernetes cluster works, and so does a VM with Docker and Docker Compose. Beyond that target we need four things: a tunnel, a way for our stack to authenticate to the Tunnels API, at least one Model Context Protocol (MCP) server in our private network, and the right outbound connectivity.

**Priya:** Must the tunnel exist beforehand?

**Tomás:** We can make it in the Claude Console or through the API. With the Helm chart, the setup hook can create one during install instead.

**Priya:** And authentication?

**Tomás:** Programmatic access is the recommended route. We configure Workload Identity Federation when the tunnel is created. The stack then mints short-lived API tokens from our identity provider, fetches the tunnel token, and generates and registers a CA certificate on its own. It takes a registered OIDC issuer, permission to manage federation rules, and a rule scoped to `workspace:manage_tunnels`.

**Priya:** What if we lack that permission?

**Tomás:** Then we go manual with static credentials: the tunnel token from the Console, plus a server certificate signed by a CA that we register there.

**Priya:** Which connections have to be open?

**Tomás:** The setup component calls `api.anthropic.com` on 443 TCP for provisioning and token rotation. At runtime, cloudflared, the Cloudflare connector, reaches the tunnel edge at `198.41.192.0/19` and `2606:4700:a0::/44` on 7844, both TCP and UDP. Anthropic's proxy reaches our MCP servers on whichever ports they are configured to use.